**Design note: moving from a direct Claude API organization to Claude Models on Google Cloud (Anthropic managed)**

**Constraint.** An existing Anthropic organization cannot be converted into one for Claude Models on Google Cloud (Anthropic managed), the offering in which Anthropic runs the Claude API and you reach it through a Google Cloud project. An organization used directly with the Claude API is no exception. The plan is therefore a cutover, and creating the new organization comes first.

**What has to be rebuilt.** API keys, workspaces, and Claude Console settings do not transfer. Access is handled by granting IAM roles on the Google Cloud project in place of creating API keys. Workspaces must be recreated in the new organization.

**What stays behind.** Files, skills, batches, and Claude Managed Agents resources remain in the existing organization. The plan should identify which workloads depend on them.

**Retention arrangements.** If the existing organization has a zero data retention (ZDR) arrangement, it will not carry over. ZDR for the new organization is requested from the Anthropic account representative.

**Rollout.** The two organizations are independent and can both serve traffic at once, which allows workloads to move gradually on a schedule the team chooses. The existing organization keeps its current billing, while usage in the new one is billed through Google Cloud Marketplace.

**Gate before production.** Review the rate limits for Claude Models on Google Cloud (Anthropic managed) before shifting production traffic to it.